**So the rollback plan in the Operations plugin's change-request skill is just a list of undo steps, right?**

The steps are only one of its three parts. In the change-request skill of Anthropic's Operations plugin (repository anthropics/knowledge-work-plugins), the Rollback Plan is a step-by-step plan to reverse the change if needed. It states a trigger, meaning when to roll back, then the steps, meaning how to roll back, and then the verification, meaning how to confirm that the rollback worked. The template reads:

```markdown
### Rollback Plan
[Step-by-step plan to reverse the change if needed]
- Trigger: [When to roll back]
- Steps: [How to roll back]
- Verification: [How to confirm rollback worked]
```